A Telegram bot freshly connected to Claude Code through the `telegram@claude-plugins-official` plugin answers its very first DM with a pairing code, even though nobody has written any configuration yet. This happens because a missing config file counts as the `pairing` policy with empty lists, which leaves every sender unknown and in need of approval with `/telegram:access pair <code>`. The file that would otherwise store the plugin's access and delivery settings is:

```
~/.claude/channels/telegram/access.json
```